A recruiter asks Claude Cowork, Claude's feature for delegated multi-step tasks, to search her Slack channels for interview feedback, and it can't reach them. Her admin on Claude Enterprise insists that Slack is switched on for the company.

The admin may be right and still have covered only one step. Connectors, which link Claude Cowork to tools such as Slack, use a three-gate model:

1. An admin enables the connector org-wide.
2. The user's role includes the connector.
3. The user links their own account.

The admin should check whether the recruiter's role includes Slack, and she should check that she has linked her own Slack account. The exception concerns that last step: if the organization sets up managed authorization through its identity provider, users don't link their accounts individually.